**Explaining Claude's thinking to a non-technical manager tomorrow. What steps happen before the answer shows up?**

Describe it as four activities followed by the write-up. During thinking, a model such as `claude-opus-5-6` restates the problem, tests approaches, checks the results, and abandons any path that doesn't hold up. It then writes its answer from that work. A shopping example makes this concrete: a $120 jacket has a 25% discount, a $15 coupon and 8% tax, and the question is which reduction should come first. In its thinking, Claude computes both orders, getting $75.00 with the discount first and $78.75 with the coupon first. Its answer says to apply the discount first and pay $81.00.